Someone at a for-profit organization who wants the capabilities of the Claude Team plan for scientists can still get them, but at standard pricing rather than at the promotional rate. This also holds for anyone else who falls outside the plan's eligibility criteria. To pick an option, they can visit claude.com/pricing for a plan comparison or ask Anthropic's sales team. The two plans that Anthropic offers for this case are Claude Team and Claude Enterprise.